While reviewing Claude usage numbers, a construction firm's office manager tries to upload a vendor contract and asks Claude to search the web for industry news in the same window. Neither works, because he is in analytics chat, the Enterprise plan feature under Analytics that handles analytics questions only. It is scoped to his organization's usage data. Web search, file uploads and connectors aren't available there, and when a question is unrelated to usage, Claude suggests starting a regular conversation instead. The fix is to split the work: questions such as "What's our seat utilization rate?" belong in the "Analytics Chat" tab, and the unrelated requests belong in a regular Claude conversation.